Halfway through a big cleanup, backend developer Sofia notices that her Claude Code conversation is crowded with partial reports from every helper she sent off. She only wants the conclusion.

Where partial results end up depends on the mechanism. With subagents and with skills, intermediate results live in Claude's context window. With agent teams, where a lead agent supervises peer sessions, they live in a shared task list. A dynamic workflow handles them differently: it is a JavaScript script that holds the loop, the branching and the intermediate results itself, in script variables. Claude's context then holds only the final answer.

Sofia should ask Claude to write a workflow for the cleanup, so the partial reports stay inside the script. The feature is available on all paid plans and with Anthropic API access; Pro users turn it on from the Dynamic workflows row in `/config`.